# Design note: earlier exchanges in the Claude Code `/btw` overlay

Side questions asked with `/btw` stay out of the main conversation history, yet Claude Code's terminal overlay keeps track of them. Two different numbers are involved.

**Twenty is what Claude sees.** In the overlay for a local session, Claude has your newest 20 `/btw` exchanges available when it answers. They last until you clear them or exit Claude Code.

**Five is what you see listed.** Above the current answer, the five newest earlier questions are shown dimmed, and anything older is summarized as a count.

Several controls work on these exchanges once an answer is on screen:

- `Shift+Left` steps to older answers, and `Shift+Right` heads back toward the current one. `[` and `]` are equivalents for terminals that don't report `Shift` with arrow keys, while `Tab` and `Shift+Tab` cycle through the same set. This navigation needs Claude Code v2.1.257 or later.
- `x` clears the list of earlier exchanges.
- `Up` and `Down` scroll the answer.
- `c` puts the answer on the clipboard as raw Markdown. A mouse selection would pick up the terminal's hard-wrapped rendering, not the source text.

Dismissal is reversible. `Space`, `Enter` or `Escape` closes the answer and returns you to the prompt, and a bare `/btw` with no question brings the overlay back on the latest exchange.

Asking this way is inexpensive under stated conditions: the question is asked in the overlay, it concerns the main conversation, and that conversation's prompt cache is still warm. In that case the cost is little beyond the answer.